Nineteen invoices are past due at a small translation agency. The office manager pastes the same stiff reminder into every email, which annoys the client who is always prompt and does nothing for the one who is always late.

The Claude Small Business plugin has a skill for collections, named invoice-chase. It ranks the overdue invoices and drafts a reminder for each, matched to how that customer has paid before. Its default tools are Airwallex, Gmail, Intuit QuickBooks, Microsoft 365, MYOB, NetSuite, Notion, PayPal, Shopify, Square, Stripe, Xero and Zoho Books.

A Pro, Max, Ultra, Team or Enterprise plan is required. Once the plugin is added in Claude on the web or the desktop app, the manager connects the agency's accounting and email tools, types `/`, and selects invoice-chase. Claude shows the reminders first, so he can read them before anything sends.